**One layout for tracing four Claude Tag settings**

Tracing the origin of a Claude Tag Slack channel's guest policy, instructions, model or reply mode works the same way in Terraform, because one layout serves all four. An attribute path written for one of these settings carries over to another by changing only the setting's name. In the `anthropic_beta_claude_tag_slack_channel` data source of the Anthropic Terraform provider, the nested schema found under `sources.guest_policy` and `sources.instructions` is repeated without change under `sources.model` and `sources.reply_mode`.

```
sources.guest_policy.slack_channel.slack_channel_id
sources.instructions.slack_channel.slack_channel_id
sources.model.slack_channel.slack_channel_id
sources.reply_mode.slack_channel.slack_channel_id
```